**Do I have to wait until tomorrow for a risk check?**

*I thought risk detection on self-hosted Claude Managed Agents only ran on its daily schedule. I'd like results for today's sessions now.*

There's no need to wait. Risk detection, the feature in which Claude reviews your agents' sessions for risky behavior, does run a check every day, but you can also start one on demand. Open the console on your self-hosted Claude Managed Agents server and click **Run check**. As in any check, your server sends new or changed sessions to Claude along with the agent's setup, and Claude sends findings back.